**We've picked the version of Claude on Google Cloud that Google runs. I assumed step one was creating an Anthropic organization. Is that right?**

No Anthropic organization is involved. With Claude Models on Google Cloud (Google managed), where Google operates Claude models as part of Google Cloud's Agent Platform, getting started means installing an SDK and then making your first request.

Install the Anthropic SDK for your language and use the client whose name contains `Vertex`, such as `AnthropicVertexClient` in C# or `VertexBackend` in Java. You authenticate with Google Cloud credentials, including Application Default Credentials, and your project needs the Agent Platform API (`aiplatform.googleapis.com`) enabled.

The new Anthropic organization you had in mind belongs to the other offering, Claude Models on Google Cloud (Anthropic managed), which begins with account setup.